**No second HTTP request needed after a Fable 5.2 policy decline**

Resending a declined prompt to another model from client code is unnecessary for Claude Fable 5.2, since the Claude API can do the re-run itself before the call ends. The recommended default for `claude-fable-5-2` is to opt in with the beta `fallbacks` parameter, which names the backup model, plus a header:

```
anthropic-beta: server-side-fallback-2026-07-01
```

```json
"fallbacks": [{"model": "claude-opus-4-8"}]
```

This default has exceptions: Vertex AI, Microsoft Foundry and Amazon Bedrock do not offer the parameter, and batch requests that carry it are rejected.